### Two script faults that empty the Claude Code status line

Failing and staying silent both leave the custom status bar in Claude Code empty. Silence means the script configured under `statusLine` printed no output. Failure means it returned a non-zero exit status, and in that case the bar is blank even if the script printed text along the way. The underlying rule is that Claude Code shows the script's output only after the script has finished with exit code 0.